**Q: New to Claude Code in VS Code here! The chat fills up with tool activity and I lose track of the actual answers. Is there a way to tidy that up without being totally blind to what it's doing?**

Turn on Focus view, which Claude Code 2.1.221 (August 4, 2026) added to the VS Code extension. It is a toggle in the chat menu that hides tool activity behind a summary for each turn, and you can expand that summary whenever you want the details. A live indicator shows the running tool, so you can still see work in progress. Besides the chat menu, you can toggle it with `Ctrl+Alt+F` or the "Claude Code: Toggle Focus view" command.